Which value belongs in a failure report sent to Anthropic about a Claude API request? Log the request ID, an identifier taken from the `request-id` header that looks like `req_018EeWyXxfu5pfWkrYcMdjWG`. With the Anthropic Python SDK, you read it from the response object through the public property `_request_id`. A helper can write it out each time a response comes back.

```python
import anthropic

client = anthropic.Anthropic()

def ask(prompt):
    response = client.messages.create(
        model="claude-opus-5-6",
        max_tokens=1024,
        messages=[{"role": "user", "content": prompt}],
    )
    print("request id:", response._request_id)
    return response
```